Marcus, a sector analyst, has peer-group figures loaded in Claude: valuations, growth, margins and quarterly revenue for several rival companies. Side by side they blur together, and he needs an ordering that shows who is pulling ahead and who is slipping.

The Analyze phase of Claude's competitive analysis workflow processes that retrieved data to identify relative attractiveness. He can send this prompt:

```
Rank these companies by revenue growth and margin expansion. Calculate the PEG ratio for each. Identify which companies are gaining market share based on relative growth rates. Flag any companies with declining margins.
```

It asks Claude for four results: a ranking, a valuation ratio (PEG) per company, a view of market share gains, and warnings on margins. The market share finding is based on relative growth rates. Marcus can then request a presentation built from these results.